**To get a monthly Zoom Video SDK total, is one call to the sessions list enough?**

No, not in the approach shown by the Zoom plugin's minutes-calculation guide (anthropics/knowledge-work-plugins). It first lists sessions with `GET https://api.zoom.us/v2/videosdk/sessions`, passing `from`, `to` and `page_size` 300, where the range runs from the first to the last day of the month. It then fetches each session's participants and adds up their participant-minutes, meaning each person's time in the session. The range is built like this:

```javascript
const from = `${year}-${String(month).padStart(2, '0')}-01`;
const lastDay = new Date(year, month, 0).getDate();
const to = `${year}-${String(month).padStart(2, '0')}-${lastDay}`;
```

The expression `new Date(year, month, 0).getDate()` supplies the month's last day.